"Abandoned work" is the term that Duvo, a builder of Claude-based agents for enterprise operations, uses for processes worth millions that nobody runs because there aren't enough hours in the day. The operations teams at Duvo's customers know what needs to happen but can't get to all of it. They cover the top 20 suppliers and the most urgent issues, while the long tail, made up of hundreds of smaller actions worth millions in aggregate, never gets touched.